**Q: My worry with asking an AI about insurance is that it makes up the details. Where does the ARAG Spain connector for Claude get its answers?**

According to its listing in the Claude marketplace, the ARAG Spain connector combines three things so that answers remain grounded in official information. The first is product information approved by ARAG. The second is guided qualification, in which the connector asks the questions needed to check initial suitability. The third is access to ARAG pricing services. The grounding is the listing's own claim about the connector, which InfiniteWatch publishes and operates with ARAG's authorisation.